**Q: We have our own agent loop in Python and don't use the tool runner. How do we handle browser toolset calls by hand?**

Pass your `browser_toolset_20260801` driver instance (`browser`) in the `tools` of `client.beta.messages.create()`. Then answer each browser `tool_use` block in the reply (`message`) with `browser.tool_result(tool_use)`. A refusal or failure comes back as an `is_error` result. After that, your loop must not run the turn's later browser actions, but every skipped block still needs a result:

```py
from anthropic.types.beta import BetaToolResultBlockParam

uses = [b for b in message.content if b.type == "tool_use" and b.toolset_name == browser.toolset_name]
results: list[BetaToolResultBlockParam] = []
for use in uses:
    if results and results[-1].get("is_error"):
        results.append({
            "type": "tool_result", "tool_use_id": use.id, "toolset_name": use.toolset_name, "is_error": True,
            "content": "Not executed: an earlier action in this turn failed.",
        })
    else:
        results.append(browser.tool_result(use))
```